# Questions and Answers: The Boundaries of marketing-claims-review

**What is the skill and when does it run?**
The marketing-claims-review skill is part of the product-legal (Product Counsel) plugin in Anthropic's claude-for-legal GitHub repository. It checks taglines, ads, emails and landing pages for claims to substantiate, reframe or cut. Pasted marketing content is meant to trigger it, as are requests like "can we say this", "check these claims", "review this marketing copy" or "is this puffery or a problem".

**Do in-house users have to pick a matter?**
By default they do not. Matter workspaces, which give each matter its own folder, are controlled by `## Matter workspaces` in the practice-level CLAUDE.md and are disabled by default for in-house users, so practice-level context applies. If they are enabled with no active matter, the skill asks the user to run `/product-legal:matter-workspace switch <slug>` or say `practice-level`.

**Can one matter's review draw on another's files?**
The skill forbids that unless `Cross-matter context` is `on`. It takes context and overrides from the active matter's `matter.md` and saves outputs in `~/.claude/plugins/config/claude-for-legal/product-legal/matters/<matter-slug>/`.

**What happens when legal research comes back thin?**
Under the "no silent supplement" rule, Claude is to report what the configured research tool found and stop. It asks whether to broaden the query, try another research tool, search the web or flag the point as unverified and stop. It is not to use web search or model knowledge unasked, because a lawyer decides whether lower-confidence sources are acceptable.

**How can a reader tell where a citation came from?**
Tool-retrieved citations keep tags such as `[Westlaw]`, `[CourtListener]`, `[FTC site]`, `[NAD]`, `[platform policy]` or the MCP tool name. Web results stay `[web search — verify]`, and citations from the user's substantiation files stay `[user provided]`. Stripping or collapsing tags is prohibited, because "a reader who verifies everything verifies nothing."